**I'm new to supporting Claude Desktop with our own inference provider. Which install problems have a ready-made troubleshooting guide?**

Six symptoms have guides for Claude Desktop on third-party (3P), which is Claude Desktop configured for third-party inference mode:

* The app shows the claude.ai sign-in screen.
* The app shows a configuration error.
* The workspace or Claude CLI fails to download.
* Windows security policy blocks the workspace.
* Claude keeps crashing after a new version is installed.
* Endpoint security software blocks chats, tasks, and Code sessions.

Match what your user sees against that list. The other route when installation or setup fails is a diagnostic report for your Anthropic representative: go to **Help → Troubleshooting → Generate Diagnostic Report** in the app and click **Export to file**.